Working with Claude AI models inside Excel and PowerPoint is not limited to Anthropic's own add-ins. When Anthropic announced Claude for Microsoft 365, it noted that another group of customers could also use Claude models directly within those two apps. That group is the customers of Microsoft 365 Copilot, and the statement named Excel and PowerPoint specifically.